Visual tokens measure image input on Claude. One visual token is a patch of 28×28 pixels, and an image uses `⌈width / 28⌉ × ⌈height / 28⌉` of them, with both divisions rounded up. A 200x200 px image works out to 8 × 8 = 64, a 1000x1000 px image to 36 × 36 = 1,296, and a 1092x1092 px image to 39 × 39 = 1,521. All three sizes pass through unresized on both of Claude's resolution tiers, standard and high-resolution.